An OBF token, short for On-Behalf-Of token, is a Zoom credential that links a Meeting SDK bot to one particular user who is present in the meeting. The bot-authentication reference in the Meeting SDK skill of the partner-built Zoom plugin (in the GitHub repository anthropics/knowledge-work-plugins) describes it as a new credential. According to that reference, Zoom added it for accountability and transparency: the token makes clear that an SDK app in a meeting belongs to a specific person who is attending.